For text-to-speech in an MCP App, the example to look at is `say-server`, and for speech-to-text it is `transcript-server`. An MCP App is an interactive interface that a Model Context Protocol (MCP) server returns to a chat. The first of those two is grouped under media with `sheet-music-server`, `video-resource-server` and `pdf-server`, and the second is grouped under utilities with `system-monitor-server` and `qr-server`. These seven examples come ready to run in the ext-apps repository of the modelcontextprotocol organization on GitHub.